**Use of the Compliance API is itself logged**

Each request sent to Anthropic's Compliance API produces a log entry of its own, with no action needed from the caller. These automatic entries carry the activity type `compliance_api_accessed`. A separate type covers review cases: when a customer responds through the Compliance API and that response closes the case, the feed shows `compliance_review_case_responded`. To list only the access entries:

```
GET /v1/compliance/activities?activity_types[]=compliance_api_accessed
```